**Walkthrough: talking to a Claude Code session**

A voice call lets you speak with Claude about a Claude Code session instead of typing into it. The feature is in beta for Pro, Max, Ultra, and Team plans, and it's available in Claude Desktop, on the web, and on Claude Mobile (iOS and Android).

**On a computer**

1. Open a Claude Code session in Claude Desktop or at claude.ai/code.
2. Click "Talk to Claude" in the prompt box.
3. Start talking.
4. Click "End call" when you want to hang up.

**On a phone**

1. In Claude Mobile, open a cloud session.
2. Tap the voice mode icon, which looks like a sound wave. Update the app if the icon isn't there.
3. Start talking.
4. Tap the X to hang up.

**During the call.** Claude responds out loud and relays what you ask for to the session. Decisions that need your sign-off are still presented visually: a permission prompt or a plan approval appears on screen, and you answer it there. Keep the session in view while you talk.

**If you're on a Team plan.** Voice calls depend on an organization setting. On Team and Enterprise plans, an Owner or Primary Owner can switch off voice mode, Claude's spoken two-way conversation feature, under Organization settings > Capabilities. Doing so disables Claude Code voice calls as well. Dictation, which turns speech into typed text, and read aloud both stay on after that change.